Samir's MCP server relays incidents that arrive by webhook, and subscribers choose a severity. A new client cannot keep a connection open or host a URL, so it will ask periodically. Samir assumes he must write the severity filter a second time for it.

He does not, with an SDK that follows the non-normative guidance in SEP-3415, the MCP Events Extension (created 2026-10-05, status Final). His event type is emit-only: it has no check function to query an upstream, so `events/poll` reads from the SDK's ring buffer, a bounded in-memory window of emitted events.

The SDK applies the author's existing hooks on that read. `match(ctx, event, arguments) -> bool` decides whether the subscriber receives an event, and `transform(ctx, event, arguments) -> event` shapes its payload. Poll subscribers therefore see the same filtering and shaping as push and webhook subscribers.